**Q: After moving to 2.22.0 of the Anthropic Python SDK, `delivery_health.last_error` on my beta telemetry destinations isn't where it was. Where did it go?**

It moved one level down. Version 2.22.0 of the Anthropic Python SDK (2026-12-16) added telemetry destinations outside beta and removed deprecated fields from the beta resource, giving it the same fields as the generally available API. The beta resource also stopped sending a beta value by default.

Read these three fields under `delivery_health.traces` instead of directly under `delivery_health`:

```
delivery_health.traces.last_error
delivery_health.traces.last_error_at
delivery_health.traces.last_success_at
```

Check your delete handling as well: the API's response to deleting a telemetry destination has `telemetry_destination_id` instead of `id`.